**My Claude Tag Bundle update returned `503`. Can I trust the Activity Feed to tell me whether it went through?**

Not in this case. After a `503` on a request that changes a Bundle through the Claude Tag API (beta, Claude Enterprise organizations only), the feed and the stored state can disagree. How they disagree depends on what you changed:

* A repository request can leave an event whose list of repository changes is empty.
* A plugin request might leave no event at all.
* A credential or domain entry request can leave events even though nothing was stored.

Read the Bundle itself to learn what was saved: its repository lists, plugin list, credential list, or domain entries, whichever the request touched.